**Q: The card is titled "Claude Sonnet 3.7 System Card", yet the link my teammate pasted says `claude-3-7-sonnet`. Did he send me the wrong thing?**

He sent the right one. The Claude Sonnet 3.7 System Card, which gives performance and safety details for Claude Sonnet 3.7, is at https://www.anthropic.com/claude-3-7-sonnet-system-card. Its title puts "Sonnet" first, but its URL puts the version first and "sonnet" second. The other Sonnet links you may have seen use the opposite order:

- Claude Sonnet 4.5: `claude-sonnet-4-5-system-card`
- Claude Sonnet 4.6: `claude-sonnet-4-6-system-card`
- Claude Sonnet 5: `claude-sonnet-5-system-card`
- Claude Sonnet 5.5: `document/claude-sonnet-5-5-system-card`

All four of those paths follow `https://www.anthropic.com/`. For Claude Sonnet 3.7, keep the version-first address exactly as he pasted it.